**Decision guide: does the Clear Street Studio connector fit the job?**

Clear Street Studio is a connector in the Claude marketplace for people with Clear Street accounts. Four questions show whether it suits a given need.

*Does the job change anything in an account?* If it does, the connector is the wrong tool. Its listing says: "The connector is read-only. It can't place orders, move cash or change your accounts." Submitting a trade or transferring cash has to be done some other way.

*Is the job to review trading?* That fits. Positions, orders and executions can all be looked up through Claude, and the coverage includes event contracts and digital asset orders. The distinction to keep in mind is between looking up an order, which the connector supports, and placing one, which the listing rules out.

*Does the job concern securities lending?* The connector supports three checks in this area. A user can see locate orders, review available inventory and consult the easy-to-borrow list.

*Is the login ready?* Having a Clear Street Studio login is necessary, but the login must also have AI connector access enabled. A user whose login lacks that access gets it turned on by contacting their Clear Street representative.

A job suits the connector when it only reads data, falls within an area that the listing covers, and is done by someone whose login has AI connector access enabled.